# Troubleshooting: an MCP server is missing or waiting for sign-in in a Claude Desktop SSH session

**Symptom.** A server defined in `claude_desktop_config.json` doesn't appear in your SSH session, or doesn't start there.

**Diagnosis.** Enter `/mcp` in the prompt box. In the **MCP servers** dialog, select the server; its status line gives the reason. `Needs a browser sign-in on <host>.` means that you obtain a sign-in link in a terminal on the remote machine and open it in your computer's browser.

**Fix.** These steps apply to a Linux remote machine and a server whose entry in your computer's `claude_desktop_config.json` runs `mcp-remote` with no `env` block.

1. In a terminal on the remote machine, list your `mcp-remote` processes, and `kill` the PID that starts each line containing your server's URL:

```bash
pgrep -u "$(id -un)" -af '^[^ ]*node [^ ]*/mcp-remote '
```

2. In that terminal, run the server's command from the config file and leave it running, for example:

```bash
npx mcp-remote https://mcp.example.com/mcp
```

3. On your computer, open the link under `Please authorize this client by visiting:` and approve. Copy the full `http://localhost:` URL that the browser redirects to, even if the page fails to load.
4. In a second remote terminal, run the command below. No prompt appears. Paste the URL and press **Enter**:

```bash
read -r url && printf 'url = "%s"\n' "$url" | curl --noproxy localhost -K -
```

5. Look for `Authorization successful!` in the output, then press `Ctrl+C` in the first terminal.
6. Enter `/mcp` in Desktop again and select **Reconnect** in the server's row.